**`slug`, `ver` and `seeded` in `artifactRead` (TypeScript Agent SDK)**

`artifactRead` is Claude Code's record of an artifact read in `WebFetchOutput`, the `WebFetch` tool's result in the TypeScript Agent SDK. It is present only for an artifact the session can publish to. `slug` names the artifact. `ver` is the version that the read put on record, and it is absent when the read recorded none. `seeded: false` marks a read whose full source didn't reach Claude, and this field requires Agent SDK v0.3.239 or later.

```typescript
artifactRead?: {
  slug: string;
  ver?: string;
  seeded?: false;
};
```